Hannah maintains a small open-source library and wrote every entry in its `.mcp.json`, the file that defines the project's MCP servers, herself. Approving six servers one after another in Claude Code feels pointless to her, and she wants a single yes that covers them all.

The Boolean setting `enableAllProjectMcpServers` gives that blanket approval. With it set to `true`, Claude Code approves every MCP server defined in project `.mcp.json` files and shows no prompt:

```json
{
  "enableAllProjectMcpServers": true
}
```

She may not need to type it. Choosing to approve all servers in the approval dialog makes Claude Code write this key to `.claude/settings.local.json`.

Two limits apply. A server named in `disabledMcpjsonServers` is still rejected. Also, in a folder whose trust dialog she hasn't accepted, Claude Code ignores the key in the shared `.claude/settings.json`, while honoring it from user settings, managed settings and `--settings`.